**Would switching platforms cost us US-only inference on Claude Fable 5.1? We haven't settled between Anthropic directly, AWS and Google Cloud.**

Among these three options, you keep it. Claude Fable 5.1 supports data residency on the Claude API, Claude Platform on AWS, and Claude Models on Google Cloud (Anthropic managed). Claude Fable 5.2 and Claude Fable 5 have the same coverage. Data residency here means choosing where inference runs through `inference_geo`, set to `"us"` or `"global"`.

The surrounding controls do differ. The Claude API and Claude Platform on AWS support it in both the Messages API and Managed Agents, while the Anthropic-managed Google Cloud platform offers it for the Messages API only. Workspace geo, which governs where data is stored at rest, isn't configurable on either cloud platform, and the Google Cloud one doesn't allow changing workspace inference geo settings.